A grant-writing agent for nonprofits accumulates very long conversations. Its developer wants three things together on the Claude Messages API: small requests, automatic summarizing once the token count gets high, and slow funder searches running in the background.

Small requests come from message threads (beta header `message-threads-2026-08-12`), which store the conversation on the server briefly. Summarizing is compaction at a token threshold, the `compact_20260112` edit, which produces `compaction` blocks. The background searches are async tools.

The combination has limits. A thread may send the `compact_20260112` edit in just one form, given at `https://platform.claude.com/docs/en/build-with-claude/compaction-threshold.md`. And when an async call is still running at a `compaction` block, the thread has to be set aside: the agent sends the full conversation without `thread`, still with the edit. The design therefore needs its own copy of the history, a record of which calls are running, and a code path with no thread.